"Here's what I'd do - OK?" takes a user far less effort to answer than a blank question about how their Claude app should be evaluated. A suggestion can be accepted almost instantly, or changed at the one decision where the user has a different view. That is why the `claude-api` skill's `/claude-api build-eval` interview places its suggested option at the top of every decision and marks it "(Recommended)".